A developer on a real-estate listings platform changes one line of a nightly description-writing job, from `client.messages().batches()` to `client.beta().messages().batches()`. The class passed to `create` has the right name, yet the types no longer line up.

The import at the top of the file is the cause. In the Claude Java SDK, the params classes for Message Batches (asynchronous groups of Messages API requests) have identical names in the regular and beta packages, so the import has to match the client path.

```java
// for client.messages().batches()
import com.anthropic.models.messages.batches.BatchCreateParams;
```

```java
// for client.beta().messages().batches()
import com.anthropic.models.beta.messages.batches.BatchCreateParams;
```

The listings job now uses the beta client, so it needs the second import. `BatchResultsParams` also keeps its name in the beta package, which makes it worth checking whenever an IDE adds an import automatically.